**Does Claude's watermark encode who made the request?**

*Experienced API dev here, curious about the payload. When my app calls the Claude API, does the watermark in the generated text embed my identity or my company's, like a per-customer fingerprint?*

No. Anthropic's text watermark, which text generated by supported Claude models carries, holds no information about you as the developer and none about your organization. It marks the output as AI-generated content, and your identity and your company's details are not part of it.

Nor is there an appended payload to inspect: the watermark adds neither tokens nor hidden characters to the response. Anthropic's news post "How Claude's text watermark works" (https://www.anthropic.com/news/claude-text-watermark) gives the background.